A freight-tracking company wants its route-summary service to call the Claude API without a long-lived secret pasted into every deployment. The service already receives signed identity tokens from the company's SPIFFE deployment, and the team wonders how Anthropic could trust them.

Workload Identity Federation (WIF) fits this case. SPIFFE, the CNCF standard for workload identity, can issue a JWT-SVID, which is an ordinary signed JSON Web Token. The service presents it to Anthropic's token-exchange endpoint. Anthropic reads the token's `iss` claim and matches it against a federation issuer that the organization has registered. In `discovery` mode, it then fetches the JSON Web Key Set (JWKS), the issuer's signing keys, through that issuer's discovery document.

The team therefore configures its SPIFFE implementation to populate `iss` with the value registered as `issuer_url`. The JWT-SVID spec does not mandate `iss`, but Anthropic requires it.